**Troubleshooting: web search comes back empty and the event loop never ends (Claude Managed Agents, beta, Python SDK)**

Claude Managed Agents (beta header `managed-agents-2026-04-01`) runs an agent in a session. The session references an environment, which configures where the session runs.

*Symptom: bash can reach package registries, but web search returns nothing.* The environment looks like this:

```python
environment = client.beta.environments.create(
    name="quickstart-env",
    config={
        "type": "cloud",
        "networking": {"type": "limited", "allow_package_managers": True},
    },
)
```

A sandbox is provisioned when a user event is sent to the session, and this configuration decides how it is built. File writes, bash commands and other tool calls execute inside that sandbox. Web search and web fetch are the exception, because they run outside it. Under `limited` networking the `allowed_hosts` list still applies to both tools, and with no hosts listed they return no pages or search results. The fix is to add the hosts the agent needs to that list. Networking and sandbox settings are customized in the environment, while the model, system prompt and tools belong to the agent configuration, which is reusable and versioned.

*Symptom: the answer prints, but the loop over the stream has no exit.* The session streams real-time updates while the agent works, and the agent emits `session.status_idle` once it has nothing more to do. The handler should break on that event:

```python
for event in stream:
    match event.type:
        case "agent.tool_use":
            print(f"\n[Using tool: {event.name}]")
        case "session.status_idle":
            break
```

Here `stream` comes from `client.beta.sessions.events.stream(session.id)`, opened before the user message is sent. The session event stream is also the means to steer the agent while it runs.